**How to tell that a message batch has finished**

The value `'ended'` marks a batch whose processing is finished, and `'in_progress'` marks one whose requests are still being worked on. The Claude Cookbook's October 8, 2024 tutorial on the Message Batches API shows a batch moving from the in-progress value to the ended value across repeated retrievals. A Python polling loop that uses the Anthropic SDK's beta batch methods stops on that change. The field that holds these values is `processing_status`.

```python
import time
import anthropic

client = anthropic.Anthropic()

# batch_id is the ID returned when the batch was created
while True:
    batch = client.beta.messages.batches.retrieve(batch_id)
    if batch.processing_status == "ended":
        break
    time.sleep(5)
```